**Code review: the scope table in a Claude Compliance API client (Python)**

The pull request adds a lookup from each job to the scope, or named key permission, that the job needs:

```python
SCOPE_FOR_JOB = {
    "activity_events": "read:compliance_user_data",
    "fetch_chats_files_projects": "read:compliance_user_data",
    "session_transcripts": "read:compliance_activities",
    "delete_chats_files_projects": "read:compliance_user_data",
    "list_connectors": "read:compliance_org_data",
}
```

**`activity_events`: change.** The Activity Feed is the Compliance API's stream of organization-wide activity events. Querying it calls for `read:compliance_activities`, and any key holding that scope will do.

**`fetch_chats_files_projects`: approved.** A Compliance Access Key, the `sk-ant-api01-...` key created in claude.ai, retrieves claude.ai chats, files, and projects with `read:compliance_user_data`.

**`session_transcripts`: change.** This entry and the first one look swapped. Sessions that users run in Claude apps and agents, Cowork and Claude Code among them, are listed with `read:compliance_user_data` on a Compliance Access Key, and the same scope retrieves their transcripts.

**`delete_chats_files_projects`: change.** Deletion has its own scope, `delete:compliance_user_data`, also carried by a Compliance Access Key. The read scope covers retrieval, so the two need separate entries.

**`list_connectors`: approved, with a comment.** This job reads plugins, connectors, and connector requests through the Admin API. The scope is right, but it works for these reads only while the organization has the Compliance API on. With the Compliance API off, keys lose this access, and they regain it when it is back on.

Suggested version:

```python
SCOPE_FOR_JOB = {
    "activity_events": "read:compliance_activities",
    "fetch_chats_files_projects": "read:compliance_user_data",
    "session_transcripts": "read:compliance_user_data",
    "delete_chats_files_projects": "delete:compliance_user_data",
    # Admin API read; unavailable while the Compliance API is off
    "list_connectors": "read:compliance_org_data",
}
```